# How to manage a message batch with the Anthropic Go SDK

Every operation on message batches in the Anthropic Go SDK (anthropic-sdk-go) is a method of `client.Messages.Batches`. In the steps below, `ctx` is a `context.Context` and `messageBatchID` is the string that identifies one batch.

1. **Create the batch.** Pass an `anthropic.MessageBatchNewParams` value to `client.Messages.Batches.New(ctx, params)`. The SDK sends POST /v1/messages/batches and gives back `(*anthropic.MessageBatch, error)`.

2. **Fetch it again.** Call `client.Messages.Batches.Get(ctx, messageBatchID, query)` with an `anthropic.MessageBatchGetParams` query. The request is GET /v1/messages/batches/{message_batch_id}, and the result is again `(*anthropic.MessageBatch, error)`.

3. **List your batches.** `client.Messages.Batches.List(ctx, params)` accepts `anthropic.MessageBatchListParams`, sends GET /v1/messages/batches and returns `(*pagination.Page[anthropic.MessageBatch], error)`.

4. **Read the results.** Use `client.Messages.Batches.ResultsStreaming(ctx, messageBatchID, query)` with `anthropic.MessageBatchResultsParams`. It sends GET /v1/messages/batches/{message_batch_id}/results. Assign it to one variable, because it returns only `*jsonl.Stream[anthropic.MessageBatchIndividualResponse]` and no separate `error`:

```go
var query anthropic.MessageBatchResultsParams
stream := client.Messages.Batches.ResultsStreaming(ctx, messageBatchID, query)
```

5. **Cancel or delete.** These are two distinct methods. To cancel, call `client.Messages.Batches.Cancel(ctx, messageBatchID, body)` with `anthropic.MessageBatchCancelParams`; it sends POST /v1/messages/batches/{message_batch_id}/cancel and returns `(*anthropic.MessageBatch, error)`. To delete, call `client.Messages.Batches.Delete(ctx, messageBatchID, body)` with `anthropic.MessageBatchDeleteParams`; it sends DELETE /v1/messages/batches/{message_batch_id} and returns `(*anthropic.DeletedMessageBatch, error)`.

Of these six methods, `New` and `List` take no batch ID. The other four take `messageBatchID` as their second argument, directly after the context.